**`"status": "running"` on a late result (Claude API async tools)**

Setting `"status": "running"` on a late result, a `tool_result` sent for an async tool call after Claude has already responded, makes it a progress update. Claude gets output while the work continues. Two rules govern `content`: it states that the work is unfinished, and it repeats nothing sent earlier except the job ID.

```json
{
  "type": "tool_result",
  "tool_use_id": "toolu_01",
  "content": "Job 12: 120 of 228 tests done so far. FAILED test_login",
  "status": "running"
}
```